**Keys that restrict user extensions in Claude Desktop on third-party (3P)**

`isLocalDevMcpEnabled`, `skillCreationEnabled`, `userPluginUploadsEnabled`, and `userPluginMarketplacesEnabled` are four managed configuration keys in Claude Desktop on third-party (3P) that control what users can add themselves. Each one defaults to `true`, and an administrator sets any of them to `false` to apply a restriction. With `isLocalDevMcpEnabled` at `false`, users can't add local MCP servers in Settings. With `userPluginMarketplacesEnabled` at `false`, users can't add or use their own plugin marketplaces in the app. The other two keys cover skills and plugin uploads.